**The `resource action` pattern in `ant`**

The `resource action` pattern governs every command of `ant`, the Claude API's CLI: a resource name comes first, an optional subresource follows a colon, then the action and its flags.

```text
ant <resource>[:<subresource>] <action> [flags]
```

```bash
ant models list
ant messages create --model claude-opus-5-6 --max-tokens 1024 ...
```

`ant --help` prints the full list of resources. Appending `--help` to a subcommand prints the flags it accepts.